The Per-Protocol Analysis Dataset, in Section 9.3 of the protocol template in the anthropics/healthcare clinical-trial-protocol skill, is a subset of the full analysis set, also called the Intention-to-Treat (ITT) set of all randomized participants. It holds those who complied with the protocol well enough that their data would likely represent the effects of the study intervention according to the underlying scientific model. The template's example is participants who took at least 80% of study intervention for 80% of the days within the maintenance period.